**Someone told me a Rakuten executive compared AI agents to the invention of the modern corporation. Did I hear that correctly, and what was the comparison?**

You heard correctly. The executive was Yusuke Kaji, General Manager of AI for Business at Rakuten, speaking with Anthropic about the company's use of Claude Managed Agents. He argued: "The modern corporation was invented to reduce the cost of coordination. We believe AI agents will do the same for innovation." The analogy turns on cost. In Kaji's account, the corporation came about to make coordination cheaper, and Rakuten expects AI agents to make innovation cheaper. The first half is Kaji's reading of history, and the second half is a belief that Rakuten holds about what agents will do in the future.